An absence of dropped thinking blocks is only half the evidence in a preserved-thinking audit on a Claude API model like Claude Fable 5.1. The test conversations must also have sent thinking back on most turns. A baseline accordingly records three things: the share of conversations that break, how first-break turns are distributed, and replayed-thinking coverage of the slice. High coverage with no drops means the harness needs no edits, and the report states plainly "No changes recommended".